**Q: Total Foundry beginner here. My resource exists. What do I click to actually deploy a Claude model?**

In the new Microsoft Foundry portal (the **New Foundry** toggle on):

1. Select **Discover** in the upper-right navigation, then **Models** in the left pane.
2. Search for your Claude model and select it. You will find one catalog entry per model, however many hosting options it supports.
3. On the model card, select **Deploy**, then **Custom settings**.
4. If this is your first Claude deployment, review the Azure Marketplace terms, select an industry, and select **Agree and Proceed**. That accepts the terms and subscribes you to the Azure Marketplace offer.
5. Configure the deployment name, model version, and region scope.
6. Select **Deploy** and wait for provisioning to finish.